**Q: Eval for a Claude API agent that can delete records. Mean score is high. Ship it?**

Not on the mean alone. How you aggregate per-case scores should match the question you are asking. The mean is the right choice for typical-case quality, such as how good the agent's work usually is.

Data deletion and irreversible actions are a different kind of question, because they are rare and high-stakes. A mean dilutes them: many easy cases that pass can hide the one case where the agent deleted something it shouldn't have. For those behaviours use fail-on-any aggregation, where a single failing case fails the metric, or report the worst case. Either reflects what matters for your deletion risk better than an average does.